The MCP project in Claude Academy's course "Building with the Claude API" is a chatbot that runs in a command-line interface (CLI). Users type into a chat prompt in the terminal and interact with a collection of documents through it. MCP stands for Model Context Protocol, and the project is designed to show how an MCP client and an MCP server work together. Because the learner builds the chatbot hands-on, in Python, the project gives practical experience with both sides of the MCP architecture.